**EFS on Amazon Bedrock**

Enterprise Frontier Safeguards (EFS), Anthropic's offering for detecting sophisticated misuse while staying compatible with zero data retention, is live on Amazon Bedrock only once the customer connects their own Amazon S3 bucket. Until that bucket is connected, Bedrock stores copies of the customer's prompts and responses in storage that AWS manages.